`content_size_bytes` and `content_sha256` are read-only attributes of the `anthropic_beta_memory` resource in the Anthropic Terraform provider. The first gives the size of the memory's text in UTF-8 bytes, and the second gives its SHA-256 digest. Both are set whichever `view` the response uses. The `content` field differs: it is `null` under `view=basic`. The two attributes therefore reveal changes without the text being fetched.